Seat tier and role are two separate settings that each user has in Claude for Government. A seat tier is a named level of access, and it determines which Claude models and which usage limits the user gets. A role controls whether the user can access the organization admin portal. Organization owners can map directory groups to both settings on the portal's Group mappings page once a SCIM connection is in place.